**Which comes first, the workspaces or the access?**

The workspaces come first. When you no longer want Claude Platform to use an Amazon S3 bucket you own, detach it from each workspace, and save the removal of Anthropic's access for the very end. Be aware of what the detach means before you start: a workspace that ceases to send its Sealed Safety Data to your bucket is no longer part of Enterprise Frontier Safeguards (EFS), the beta feature that customer-owned storage belongs to.